**Q: Which Anthropic Python SDK release introduced Effort and Autocompaction? I thought they came out months apart.**

They came out together. Version 0.75.0 of the Anthropic Python SDK, released on 2025-11-24, added support for both Effort and Autocompaction. That release also added support for advanced tool use features and for Computer Use v5, and it was the version that brought support for Claude Opus 4.5.

If your project is on 0.74.0 (2025-11-18) or older, it predates all four features. A single upgrade to 0.75.0 covers Effort, the advanced tool use features, Autocompaction, and Computer Use v5.